**`platform_message_batch_deleted` in the Claude Compliance API**

`platform_message_batch_deleted` appears in the Claude Compliance API activity feed (`GET /v1/compliance/activities`) after a Message Batch is deleted through `DELETE /v1/messages/batches/{message_batch_id}`. The deletion it describes covers the batch along with its results. The record's `message_batch_id` field holds the ID of the batch that was removed, as in this excerpt:

```json
{
  "type": "platform_message_batch_deleted",
  "message_batch_id": "msgbatch_01HX..."
}
```